**Seeing a `conversion webhook` error from `kubectl` two minutes after upgrading GKE for the self-hosted Claude Managed Agents sandbox move. Abort?**

No. If that error appears in the first few minutes, retry. In the first step of the move from the Agent Sandbox `v1alpha1` API to `v1beta1`, a cluster earlier than 1.36.3-gke.1767000 is upgraded to that version or a later 1.36 version so that GKE serves both APIs. This command tells you when to proceed:

```bash
kubectl -n cma get sandboxes.v1beta1.agents.x-k8s.io,sandboxclaims.v1beta1.extensions.agents.x-k8s.io,sandboxtemplates.v1beta1.extensions.agents.x-k8s.io,sandboxwarmpools.v1beta1.extensions.agents.x-k8s.io
```

Go on to the next step, editing the sandbox values files, as soon as it returns no error. Sandboxes can stop working from the cluster upgrade until the move ends.